The `safeguards` request field describes a Claude Desktop session so that the model provider behind an LLM gateway can judge each action in Auto mode. A gateway that logs request bodies logs this field too. It includes details such as:

- Auto mode rules, including any added by the organization or, in Code sessions, by the user
- permission rules and folder paths, including the user's home folder
- a user name, such as the device login name or the part of the user's Git email address before the `@`
- Git state such as the branch, the remotes, and the number of changed files